**`endMeeting(meetingId)`** is the example in the partner-built Zoom plugin's meeting-automation guide (a Claude plugin in anthropics/knowledge-work-plugins) for ending a Zoom meeting that is currently live. It differs from the guide's deletion examples in HTTP method and path: it sends a PUT, not a DELETE, to `https://api.zoom.us/v2/meetings/{meetingId}/status`. The request body is `{ action: 'end' }`, and a Bearer access token goes in the `Authorization` header.

```javascript
async function endMeeting(meetingId) {
  await axios.put(
    `https://api.zoom.us/v2/meetings/${meetingId}/status`,
    { action: 'end' },
    { headers: { 'Authorization': `Bearer ${accessToken}` }}
  );
}
```